**Q: Sorry if this is basic, but does Anthropic publish anything in-depth about Claude Haiku 5.5? I don't know what such a thing would be called.**

It is called a system card, which is the name Anthropic uses for most of its detailed model documentation. The one you want is the Claude Haiku 5.5 System Card:

https://www.anthropic.com/document/claude-haiku-5-5-system-card

That card gives detailed documentation of Claude Haiku 5.5. Include the `/document/` part when you share or save the link, because it belongs to the address. Check the version too: Claude Haiku 4.5 has a different card with a similar name, at https://www.anthropic.com/claude-haiku-4-5-system-card.